Marguerite coordinates communications for a nonprofit. She wrote down the steps and tone for donor thank-you letters so that Claude follows them, and staff across the organization can use the result on claude.ai. Before the next staff meeting she wants to know whether it caught on, without asking for a show of hands.

What she wrote is a skill, a set of instructions that teaches Claude a workflow, including its steps, its defaults and what good output looks like. For a plugin or skill used inside an organization on claude.ai, adoption and activity figures appear on the plugin's page in claude.ai. Marguerite should open that page and read the figures there.

She has no need for the developer portal, which holds usage figures for plugins and connectors listed in Anthropic's directory.